**Workspace trust in WSL sessions**

The workspace trust dialog in Claude Code Desktop appears the first time a WSL session, a Code tab session running inside a WSL 2 distribution on Windows, opens a given folder. Trust is granted per distribution and folder. Trusting a folder in one distribution therefore doesn't extend to another distribution, and it doesn't cover the same path on Windows either.